**Where can I make or add my own Skill for Claude? I assumed custom ones were API-only.**

They are not limited to the API. Custom Skills are Agent Skills that you author yourself to package domain expertise and organizational knowledge, and there are three ways to get one in place:

- Create it in Claude Code.
- Upload it through the Skills API.
- Add it in claude.ai settings.

The Skills API is therefore one of three options. Custom Skills sit alongside Anthropic's pre-built Skills for PowerPoint, Excel, Word and PDF, and they are the kind to use when the knowledge comes from your own field or organization.